The `alerts.json` file supplies alert data to the `ops` tool category in the freeform breakout of Anthropic's Agent SDK workshop, alongside `services.json` and `runbooks.json`. It is a JSON array whose objects have four fields: `fired_at`, `service`, `severity` and `message`. The value of `severity` is one of `info`, `warning` or `critical`.

```json
[{"fired_at": "...", "service": "...", "severity": "info|warning|critical", "message": "..."}]
```